To rename a Claude Managed Agents session on Amazon Bedrock, edit its metadata, adjust its spend ceiling or swap its agent's tools, send a POST request to the session's own path. The matching body fields are `title`, `metadata`, `budget` and `agent`, and none of them is required. The session to change is picked by its unique identifier in the URL, and the response is a `BetaManagedAgentsBedrockSession` object. This beta operation is called Update Session:

```
POST /anthropic/v1/sessions/{session_id}
```